**Questions and Answers on the Conviso MCP Server**

*What is it, and where is it listed?*
The Conviso MCP Server appears in the Claude marketplace as a plugin. Its purpose is to expose the Conviso Platform to clients that use MCP, the Model Context Protocol.

*Is it read-only?*
No. The listing says MCP clients can both read and write Conviso Platform data through it.

*Which records can its shortcuts create?*
Curated write shortcuts exist for creating four kinds of record: vulnerabilities, projects, assets and tickets. A further shortcut changes an issue's status.

*Can it start security testing?*
Two of the curated shortcuts do so. One runs DAST, which stands for dynamic application security testing, and the other triggers an AI-pentest.

*Why do these particular actions have shortcuts?*
The listing describes the shortcuts as covering the most common writes.

*Does it include tools for metrics?*
It lists two. Their names are `get_mttr_over_time` and `get_overall_risk_score_history`, and both names refer to a measure across time.

*Is there a tool for dates?*
Yes, `get_today_date` is among the listed tools of the Conviso MCP Server.

*What data does the listing's summary name?*
Its one-line description reads: "Read and write Conviso Platform data (companies, projects, issues, assets, tickets, requirements, applications, scans, supply chain, AI-pentest, threat modeling) from MCP clients."